"How often will the junior model ask the senior one, and does the senior one always answer?" A developer of a housing-price chart explainer needs both answers before building a two-model setup. Claude Managed Agents offers an advisor for this: an executor model works the task and consults a stronger model.

Anthropic ran such a pairing twice on August 30, 2026, on the Chartography chart-reading benchmark, with Claude Opus 5 at low effort as executor and Claude Fable 5.1 as advisor. The advisor was consulted on 88% of tasks in each run. The runs scored 63.0 and 67.0 at $0.47 USD a chart. Of the advisor's 219 replies, 4 came from Claude Opus 5 instead, each after a production safety filter stopped the advisor's own reply. In that pairing, consults were frequent, and a small share of the advice did not come from the configured advisor model.